**The report builder in `/claude-api build-eval`**

The report builder is the part of the `/claude-api build-eval` workflow that produces `report.html`. It works on cases already in the row shape used for eval results in `results.jsonl`. Case text is escaped, sanitized and sandboxed on the way in, which makes the builder the one safe HTML surface for untrusted eval content drawn from transcripts, tickets and logs. The alternative to using it is to keep the review in markdown.